Aisha fixed the email mapping for her biotech company's Claude app in Okta, waited for the regular sync to run, and found that the old addresses were still there.

After a mapping change that corrects an Okta SSO/SCIM email mismatch, where provisioning and single sign-on send Claude different emails, a full re-sync is required. An incremental sync will not update existing records. This concerns Claude Enterprise plans and Console organizations using SCIM provisioning.

To re-evaluate everyone assigned, Aisha clicks "Force Sync" in Provisioning → To App. To update only specific people, she can use Provisioning → Push Users, select the affected people, and choose Push Now. She then checks the Okta System Log at Reports → System Log for provisioning errors. Only after verifying that the updated email values appear in the provisioning logs does she ask her colleagues to retry their login.